**If I tell Claude Opus 5.6 to aim for 70% of any length limit, won't it shortchange someone filling a 300-word application box?**

Not with Anthropic's full sample system prompt text for strict limits. After the sentence that sets the target of about 70%, it continues:

```text
When you edit the user's own text or write a piece for a form or application, stay just under the limit instead. A limit given with one request covers only that reply, and one set for the whole conversation holds for later replies until the user asks for something longer. Go over a limit rather than leave out safety information.
```

The application essay should therefore land just under 300 words, and the same exception covers edits of the user's own text. A one-off limit ends with that reply, a conversation-wide limit lasts until the user requests something longer, and safety information takes priority over the limit.